**PostModelSwitch matcher in Claude Code**

A PostModelSwitch matcher decides which model changes run the hook in Claude Code v2.1.251 or later. It follows the PreModelSwitch rules, and Claude Code compares it against the canonical name of the model the session switched to. This configuration uses a regular expression to add guidance whenever the session's model becomes any Opus model:

```json
{
  "hooks": {
    "PostModelSwitch": [
      {
        "matcher": ".*opus.*",
        "hooks": [
          {
            "type": "command",
            "command": "echo 'On Opus, delegate implementation work to subagents and keep this conversation for planning and review.'"
          }
        ]
      }
    ]
  }
}
```